# Design note: storing tunnel certificate records

**Context.** An internal tool registers CA certificates for MCP tunnels through the Claude Admin API endpoint `POST /v1/organizations/tunnels/{tunnel_id}/certificates` and keeps a record of each response. The endpoint is in beta and deprecated. It will be removed after a migration window and is superseded by `/v1/tunnels` on the Claude API. Each response is a `BetaOrganizationTunnelCertificate` object, and this note decides how its fields are stored.

**Timestamps.** All three are RFC 3339 datetime strings, but they differ in nullability.

| Field | Meaning | Meaning of `null` |
|---|---|---|
| `created_at` | When the certificate was registered | Not nullable |
| `expires_at` | When the certificate expires | It does not expire |
| `archived_at` | When the certificate was archived | It is not archived |

The columns for `expires_at` and `archived_at` must accept nulls, and the tool should not treat a null as missing data. An expiry reminder skips any record whose `expires_at` is `null`, since that certificate has no expiry.

**Fingerprint.** The `fingerprint` field gives the certificate's SHA-256 fingerprint as a hex string in lowercase. Before the tool compares it with a fingerprint from elsewhere, it converts the other value to lowercase hex.

**Capacity.** No more than two non-archived certificates fit on one tunnel. The tool counts the records that share a `tunnel_id` and have `archived_at` equal to `null`, and it declines to send another registration when that count is two. A stored record reflects only the response received at registration, so the tool has to update `archived_at` when a certificate is archived later.